An accounts-payable tool pulls vendor, date and total out of invoices. To get clean JSON, the developer defined a `record_invoice` tool and made Claude call it on every request. On Claude Fable 5.2, that trick returns a 400 `invalid_request_error`.

Making the model call a tool is forced tool use, and Claude Fable 5.2 doesn't support it. The Messages API rejects `tool_choice` set to `{"type": "any"}` or to `{"type": "tool", "name": "..."}`.

Schema-valid JSON is available in two other ways. One is strict tool use: set `strict: true` for the tool and keep the tool choice on auto.

```json
"tool_choice": {"type": "auto"}
```

The other is JSON outputs. Both belong to structured outputs, which aren't available for Claude Fable 5.2 in an organization with customer-managed encryption keys. In such an organization, omit `strict` and validate the tool input in code.